`ant auth status`, an Anthropic CLI command, is one of two places to read the organization ID that the Anthropic Terraform provider (beta) requires on the Claude API. It shows the ID once the user has logged in. The other place is the Claude Console, on the Organization settings page. In both, the ID is a UUID, and it is the value for the provider block's `organization_id`.